A game studio has just created a GitHub repository for its new title, and the producer asks the studio's admin to let @Claude, the agent that teammates tag in chat, work with the code.

The config-guide skill of the claude-tag-troubleshoot plugin, in Anthropic's claude-tag-plugins repository, gives the steps in order. First, the admin installs the Claude GitHub App on the repository. Next, in admin settings, the admin adds the repo to an identity profile's repository permissions, the setting that lets a session read, and optionally write, specific repos. After that comes an optional step: adding the repo to an agent scope's default sources, so that it is auto-cloned into new sessions. That step comes last because a repo must be permitted on an identity profile before it can be a default source, and the default-source listing grants no access on its own.